When reasonable people can disagree about whether an output passes an eval case, the resulting score says as much about grader opinion as about what the model can do. "Write a good summary" is an example of a criterion with this weakness. As a test, imagine handing one output to two domain experts working independently and asking each for a pass or a fail. If their verdicts would match, the case has unambiguous success criteria.